**Briefing: Lovable as a Claude Platform customer**

**The company.** Lovable is a software startup located in EMEA (Europe, the Middle East and Africa). Anthropic profiles it in a customer case study for the Claude Platform.

**The product.** A user describes an app in plain language, and Lovable produces production-grade software from that description. The user then shapes the result through back-and-forth conversation, refining it until it matches what they had in mind.

**The headline claim.** Anthropic titled the case study "Lovable helps anyone create software 20x faster with Claude."

**Revenue.** According to the case study, Lovable launched in November 2024 and reached $200 million in annualized recurring revenue (ARR, recurring revenue stated as a yearly amount) 12 months later. ARR was $400 million at the time of writing.

**Usage.** The case study reported three activity figures, each measuring something different:

- Cumulative output: more than 50 million projects had been built on the platform since launch.
- Daily pace: projects were being built at over 200,000 per day.
- Audience: the apps that people built on Lovable drew more than 600 million visits a month.

**Customers.** The case study says that Lovable serves non-technical founders, teams of all sizes and large enterprises. The enterprises it names are Microsoft, Uber, HubSpot and Zendesk.